To save himself from exporting values in every terminal, Tomás had his Claude Code extension set several environment variables by itself. One of those lines now throws an error.

The extension is a mod, plugin code that runs inside Claude Code, and the failing line is a call to `$.env.set`. The error it throws contains:

```text
is not for plugins outside policy to change
```

Claude Code's built-in guard produces that wording. The guard can refuse individual calls that a mod makes, and in this case the mod tried to change an environment variable that the guard refuses. The message arrives as the error thrown by `$.env.set`, so it points at the call responsible. Tomás fixes it by removing that `$.env.set` call from the mod.